The owner of a code-review bot notices that one request in a long Claude API session cost far more than its neighbors, despite a similar token count. That request came right after a settings change.

The spike comes from prompt caching prices. Normally the repeated prefix is read from the cache, and a read costs a small fraction of the input price, with the fraction depending on the model. When a change invalidates the cache, the part of the prefix it affects has to be written again. Writing to the 5-minute cache is billed at 1.25x the input price, more than the input price itself.

On Claude Opus 5.5, for example, those tokens move from 0.05x to 1.25x. The bot's owner can avoid repeats by keeping the prefix unchanged, or by sending changes in a message where the model supports that.